"Launch the campaign?" asks a marketing agency's agent on the Claude API, and its turn ends. The agency's application counts the next `user` message as a go-ahead. Minutes later ads start spending, although the account manager never typed a word.

The cause was an audience estimate running as an async tool, whose result can appear much later in the conversation than its call. After Claude ends its turn, an application can send a `user` message that contains only such late results, and this one did. The user didn't write that message, so it must not count as approval of a risky call in Claude's next response.

The launch function should refuse until the agency's own records show the account manager's approval, filled from the approver rather than inferred from a message's role.